Before a weekend hackathon, a university lab manager named Tomás wants to check how much prepaid money his team has left to spend on API calls. He also wants to look up the documentation while he is there. He scans the sidebar of the Claude Console and doesn't see where to start.

He should look up instead. In the Claude Console's new navigation, announced in Anthropic's changelog, three things sit in a new top bar: search, docs and the credit balance. The sidebar now groups pages into sections such as Messages and Agents, and the top bar holds those three items. Tomás can find the credit balance and the docs in the same place, and search is there as well.